**Q: We got advice on this same country before. I believe the international-expansion skill still sends the full briefing and logs it as one tracker item. Have I got that right?**

Yes on both counts. The international-expansion skill in Anthropic's employment-legal plugin tells Claude to add the outside-counsel briefing request to the expansion tracker, the file of open items that persists across sessions, as a single open item. Its owner is Outside Counsel, its status is open, and the full briefing agenda goes in the questions field. When the team has asked about a jurisdiction before, the briefing still goes out. In the skill's words, "this is a currency check, not a first contact."